# Pre-flight checks for a Python Compliance API client

Several 400 `invalid_request_error` responses from the Claude Compliance API can be caught before a request leaves the machine. This Python function inspects a dictionary of query parameters, with `datetime` objects for time filters.

```python
def preflight(params, max_limit):
    if "activity_types" in params:
        raise ValueError("use activity_types[]")
    if params.get("limit", 0) > max_limit:
        raise ValueError("limit exceeds this endpoint's maximum")
    for name in ("tool_use_input_max_bytes", "tool_result_max_bytes"):
        if name in params and params[name] != -1 and params[name] <= 0:
            raise ValueError(f"{name}: positive byte count or -1")
    for name, value in params.items():
        if name.startswith(("created_at.", "updated_at.")) and value.utcoffset() is None:
            raise ValueError(f"{name}: needs a UTC offset")
```

- **Suffix.** Array filters end in `[]`. Without it the server sees an unknown parameter, rejects it, and suggests the defined name.
- **Limit.** `max_limit` is an argument because each list endpoint has its own ceiling. In `limit: Input should be less than or equal to 1000`, the number is the responding endpoint's maximum.
- **Truncation.** The two byte parameters apply to the local and remote session transcript endpoints, where `-1` means the server maximum and `0` fails.
- **Offset.** Values go out as RFC 3339, for example `2024-03-01T00:00:00Z` or `2024-03-01T00:00:00+00:00`. The local session list (`GET /v1/compliance/apps/sessions/local`) answers an offset-free one with `created_at.gte: Input should have timezone info`.

One further check suits that list: the upper `created_at` bound must fall after the lower, with equality allowed only for `created_at.gte` plus `created_at.lte`. Otherwise the server names both, as in `created_at.lt must be strictly after created_at.gte.` Raising the upper bound or omitting a bound resolves it.

Whatever slips through is reported with the parameter name first, an element position for arrays, and then the constraint:

```text
created_at.gte: Input should be a valid datetime or date, invalid character in year
activity_types[].0: Input is not one of the permitted values.
```